**Q: Can I check what recurring jobs Claude Tag has in a different Slack channel without going there? I'd rather not dump that list on everyone here.**

You can. Add the channel mention or the channel's ID after `!scheduled`, the command that lists a channel's routines (its scheduled jobs, watched channels, and other standing work):

```text
@Claude !scheduled #other-channel
```

Two conditions apply: you must be a member of that channel, and it must belong to your organization.

Your concern about the audience is handled. Claude sends the list in a reply only you can see, so the other channel's routines aren't posted for everyone in the channel where you asked.